**Briefing: the Omitly plugin for Claude**

Omitly is a plugin in the Claude marketplace, listed at claude.com/marketplace/plugins/omitly. Its listing describes it as "Free on-device PDF tools for Claude." On-device means that the tools work on the user's own computer, and the listing states the consequence directly: "Your PDFs never leave your machine."

**What it does.** The listing names three kinds of work:

- finding sensitive content in a PDF
- checking whether a redacted PDF still exposes sensitive text
- merging, splitting, extracting and editing pages

The first two concern what a document reveals. The third is page handling, which changes how a PDF is assembled.

**What it includes.** Four items come with the plugin. One, named Omitly like the plugin itself, is marked "Runs on your computer." The others are omitly-pre-send, omitly-redaction and a command named `/check`.

**The command.** According to the listing, `/check` examines a local PDF for sensitive content that is still exposed or recoverable before the file leaves the machine:

```
/check
```

Its description repeats the plugin's claim about where files stay. The check is on-device, and the PDF never leaves the user's machine.

**Getting it.** The marketplace page for Omitly carries an "Add to Claude" link, which opens in a new tab.